Secret handling can drop out of an MCP integration entirely in Claude Managed Agents. The developer doesn't generate a token, doesn't keep one anywhere and has no rotation to perform, and the call reaches the server as the agent instead of as the developer. This part of agent identity goes by the name workload authorization grants, abbreviated WAG. It's a request-only beta on the Claude API, modeled on the draft published at https://datatracker.ietf.org/doc/draft-carleton-workload-authz-grant/.